# Comparing Zoom's Three Classic Account Scopes

The Zoom plugin in Anthropic's knowledge-work-plugins repository includes a reference to Zoom's classic OAuth scopes, the named permissions that a Zoom app requests. Its Account category holds `account:master` ("View and manage sub accounts"), `account:read:admin` ("View account info") and `account:write:admin` ("View and manage account info"). The table shows which APIs the reference associates with each.

| API area | `account:master` | `account:read:admin` | `account:write:admin` |
|---|---|---|---|
| Sub accounts | create, list, get details, disassociate | not listed | not listed |
| Account owner | update | not listed | update |
| Options | update | not listed | not listed |
| Plan usage | get | not listed | not listed |
| Upcoming renewal accounts | list | not listed | not listed |
| Managed and trusted domains | get | get | not listed |
| Virtual background files | upload, delete | not listed | upload, delete |
| Account settings | not listed | get | get, update |
| Locked settings | not listed | get | get, update |
| Webinar registration settings | not listed | get | get, update |
| Indicators settings | not listed | get | get |

Both `account:read:admin` and `account:write:admin` also list a second indicators API, "Get indicators settings [Deprecated]".

Some APIs cross between scopes. Updating the account owner and uploading or deleting virtual background files appear under both `account:master` and `account:write:admin`. The two domain lookups, "Get account's managed domains" and "Get account's trusted domains", appear under `account:master` and `account:read:admin`, and `account:write:admin` omits them.